**Clearing a tainted grant with `terraform untaint`**

`terraform untaint` is the command to run, with the grant's address, when a Terraform plan says a grant "is tainted, so must be replaced." and that grant is present in Google Cloud. If the grant isn't there, use `terraform state rm` on its address and then apply again. In neither case should the plan showing the message be applied. These steps concern the Terraform file for Claude's customer-owned storage in Enterprise Frontier Safeguards (beta).

```bash
# The grant is in Google Cloud
terraform untaint <address>

# The grant is not in Google Cloud; apply again afterward
terraform state rm <address>
```